**When Claude Code plugin monitors start and stop**

Plugin monitors, the background shell commands that send Claude notifications in Claude Code, have limits at both ends of their life. They don't start in non-interactive mode with the `-p` flag. They also aren't stopped by disabling their plugin partway through a session: any monitor that is already running continues, and it stops when the session ends.